**Sorting out a ski resort's reasoning settings**

Searching a ski resort's codebase turns up a hard-coded reasoning allowance in a lift-staffing script and a snow-report writer. A third copy sits in a draft pull request for a new lesson-booking bot. The maintainer has to decide which ones stay.

All three use extended thinking, the deprecated Messages API setting written as `thinking.type: "enabled"` with `budget_tokens`. Two situations justify it. In the first, the model being called rejects adaptive thinking, so a budget is the way to get thinking from it. In the second, existing code already sets a budget and is being maintained until it can be migrated.

The two older scripts qualify under the second reason for now. The new bot qualifies only if its model rejects adaptive thinking; otherwise it should use adaptive thinking with effort. Moving any of them to Claude 4.7 or later forces the change, since those models return a 400 error for budgets.